`inputResponses` holds the user's answers when an MCP client retries a call after elicitation (a server asking the user for input) in Model Context Protocol version 2026-07-28. Each answer uses the same key that the server gave its request in `inputRequests`. If the server asked under `bookingConfirmation`, the answer goes under `bookingConfirmation`, and the retry repeats the original tool `name` and `arguments`. An excerpt of the retry:

```json
"params": {
  "name": "bookVacation",
  "arguments": {
    "outboundFlight": "EX101",
    "returnFlight": "EX102",
    "hotelId": "beachfront-hotel"
  },
  "inputResponses": {
    "bookingConfirmation": {
      "action": "accept",
      "content": { "confirmBooking": true, "seatPreference": "window" }
    }
  }
}
```